**Tailoring suggestions with web search, then inviting follow-ups**

To match Claude Code automation suggestions to the exact tools, frameworks and libraries of a project, Claude is instructed to run web searches instead of relying only on bundled reference files, which hold common patterns. At the close of its answer, Claude is also supposed to tell the user that more recommendations are available on request in any category. These two guidelines, "Go beyond the reference lists" and "Tell users they can ask for more," appear in the `claude-automation-recommender` skill of the claude-code-setup plugin.